A game developer named Tomás lost his Wi-Fi halfway through a refactor that Claude was doing on his build server. Before he gets back online, he wants to know whether Claude froze at the moment of the drop or carried on.

In a Claude Desktop SSH remote session, the Claude Code engine runs on the host. When Claude Desktop disconnects, the engine finishes the current turn, meaning Claude's work until it finishes responding, or it stops at a permission prompt. After that it idles.

Idle doesn't mean inert. The engine can still start a turn by itself, for example when a `/loop` task comes due or a background command ends. If Tomás left a test suite running in the background, its completion can start a new turn while his laptop is still offline.